Oskar's data-cleaning agent appends a short reminder to the conversation on every pass through its loop. It ran without trouble until he added history summaries, and now it throws an exception right after a summary arrives.

The cause is a rule of the Anthropic Python SDK tool runner under the `compact-2026-09-04` beta. After `runner.compact_before_next_turn()`, the runner yields a compaction response, the summary that is about to replace the messages. While that response is being handled, `append_messages()` raises, and so does replacing `messages` with `set_messages_params()`. Other params can still be changed at that point.

The response has `stop_reason == "compaction"`, so Oskar skips his reminder on that pass:

```py
for message in runner:
    if message.stop_reason == "compaction":
        continue  # no changes to messages here
    # append the reminder on ordinary turns
```